**Where to spend animation effort**

Aisha is building a page for a music festival and has added small wiggles and fades everywhere, yet the page still feels lifeless. She wants to know where movement pays off.

One answer comes from the frontend-design skill, an example set of custom instructions for Claude in Anthropic's November 19, 2025 article "How to create Skills: Key steps, limitations, and examples". It says to focus on high-impact moments, holding that one well-orchestrated page load with staggered reveals, using `animation-delay`, creates more delight than scattered micro-interactions.

The skill also sets tool preferences. For HTML, Claude should prioritize CSS-only solutions. For React, it should use the Motion library when that library is available. Beyond the page load, the skill calls for scroll-triggering and for hover states that surprise.